The Makers Station page for Code w/ Claude 2026 offered three example ideas for what to ask Claude to build on an M5Stack Cardputer. The first was a magic 8-ball that answers when it is shaken. The second was a pocket weather report. The third was a pixel pet that wiggles while Claude is thinking. They were posed as suggestions, and Claude would write the code for the chosen project and flash it to the device.